**Sending a chat message to everyone in Zoom Client View**

A `userId` of `0` means "everyone" when an app posts a chat message in the Zoom Meeting SDK Web Client View. The text itself goes in the `message` key of the same options object. Both keys are passed to the chat method on `ZoomMtg`, the Client View's API object, and that method is named `sendChat`.

```javascript
// Send chat message
ZoomMtg.sendChat({ message: 'Hello!', userId: 0 });
```